Adaptive thinking with `prefix_mismatch_behavior` set to `"drop_block"` is the configuration for measuring preserved-thinking breaks, meaning `thinking` blocks invalidated by edits to earlier conversation content. It goes to the Claude Messages API on the target model under a beta header:

```http
POST /v1/messages
anthropic-beta: thinking-binding-controls-2026-08-01

{"model": "<the target model>", "max_tokens": 4096,
 "thinking": {"type": "adaptive", "block_binding": {"prefix_mismatch_behavior": "drop_block"}},
 "system": ..., "tools": [...],
 "messages": [ ... ]}
```

The `messages` array must contain the entire history, and its thinking blocks must be replayed verbatim.